A warehouse inventory agent records stock notes as its last action in each session. Its developer wants to know how those closing notes leave the sandbox, and whether a cleanup job must delete the folders afterward.

For Claude Managed Agents (beta) on a self-hosted environment, the worker covers both jobs. The notes live in a memory store, which the worker downloaded into a directory under `/mnt/memory/`. Two events trigger a final sync back to the store: the session ends, or it stays idle for the worker's idle limit, which defaults to 60 seconds.

The final sync may run for up to 60 seconds, and any change still not uploaded at that point is lost. After that, the worker removes the store directories it created, so no separate cleanup job is needed for a session that finishes this way.